"Data Export and Import" is scenario 11 in `prompts/canopy/BUILD_PLAN.md`, the Canopy app specification in the archived anthropics/riv2025-long-horizon-coding-agent-demo repository. It tests two exports: "Export Project Data" in Project Settings must download a JSON file, and "Export All Data" under Settings > Data Management must download a complete backup. The Import function must load a previously exported file correctly. Clear All Data, which asks for confirmation, must reset the app to a fresh state, after which the tester imports the backup to restore it.